# Design note: the two layouts of Claude Tag's Slack controls

Claude Tag, which runs `@Claude` in Slack, presents its on-or-off controls in one of two layouts.

**The single-switch layout** is the normal one on the Team plan. **Respond in channels**, at the top of the **General** tab at **Claude's access > Channels > Slack**, turns Claude on or off in the channels of all connected workspaces together. It takes the place of per-workspace and per-channel controls. One limit applies: a workspace that was turned off on its own isn't overridden by it.

**The detailed layout** appears on the Enterprise plan. The **Slack** page shows **Respond in all channels** in the same spot, and every workspace and channel page carries an enable switch, which turns Claude on or off there, along with a **Claude Tag version** setting. Admins reach those pages from `claude.ai/admin-settings/claude-tag` through the **Channels** tab under **Claude's access**, where channels are searchable by name.

A Team organization also gets the detailed layout when its Slack configuration can't be expressed as one on-or-off choice. Any one of four conditions is enough:

- The **Slack** page, a workspace, or a channel is set to **Legacy (disabled)**, the earlier per-user Claude in Slack.
- A workspace or channel is set to **New**, meaning Claude Tag, on its own page.
- A channel is switched off on its own page.
- A bundle or connector is added directly to a channel.

Two organizations on the Team plan can therefore see different switch names on the **Slack** page.